Client `tool_result` blocks sent for a mixed server and client tool turn set off three steps on the Claude API. The API attaches them to the assistant turn, which is still open. It runs the server tool it had deferred, or resumes code execution if that was paused. Claude then continues. For a server tool that Claude called directly, the next response opens with the result block for the earlier `server_tool_use` `id`, followed by new content and a fresh `stop_reason`.